The deal-team-summary skill, in Anthropic's corporate-legal plugin (anthropics/claude-for-legal), tells Claude to close with a next-steps decision tree, following the `## Outputs` section of the plugin's CLAUDE.md configuration. The tree has five default branches: draft the X, escalate, get more facts, watch and wait, and something else. The skill calls these "a starting point, not a lock-in" and asks that the options be customized to what it just produced. The lawyer picks.